**Now that Anthropic serves git for our sessions, can I strip every git credential from the host? We do have a `post-session` hook that pushes.**

Keep the credentials that hook needs. The Anthropic git proxy covers the runner's clone and the session's own fetches and pushes, but not pushes made from the host. On a Claude Code self-hosted runner, the `--push-outcome-on-release` push and any push your `post-session` lifecycle hook makes still use the runner host's own git credentials and its network path to `github.com`.

Don't store those credentials in the global git config. With `--use-anthropic-git-proxy` set, the runner deletes and replaces that config at startup and before each session, with no backup. Self-hosted environments are in public beta on Team and Enterprise plans.